**I assumed interrupting wipes out the messages my user had queued up. Doesn't it?**

It doesn't. Once the session's first turn has started, Claude Code goes on to process pending messages after the interrupt unless you cancel them first, and it may merge several of them into a single turn.

The TypeScript Agent SDK tells you which ones are affected. On Claude Code v2.1.205 or later, `interrupt()` resolves with a receipt whose `still_queued` array holds the UUIDs of the user messages pending at the time of the interrupt. That covers messages still waiting in the queue and also any that Claude Code had already pulled off the queue for the next turn. An interrupt sent before the first turn starts behaves differently: that turn is aborted.